A data analyst who mostly writes SQL wants to send her first prompt to Claude from a script. She has the URL and key ready but doesn't know what belongs in the JSON that she posts.

The Claude API's Create a Message endpoint (`POST /v1/messages`) takes a list of input messages and generates the next one. The API reference's example body starts with these four fields:

```json
{
  "max_tokens": 1024,
  "messages": [{"content": "Hello, world", "role": "user"}],
  "model": "claude-opus-5-5",
  "stream": false
}
```

`max_tokens` is the maximum number of tokens to generate before stopping; generation may stop earlier, and the highest allowed value differs by model. Each entry in `messages` has a `role` and `content`. `model` names Claude's model, here `claude-opus-5-5`. The full example adds three more top-level fields: `system`, `thinking` and `tools`.